If Claude is speaking up too often in a Slack channel, the people in that channel can usually fix it themselves by telling Claude Tag so, right there, unless `Channel member edits` is set to `Block`. The result is shared: it affects every person's threads in the channel, whoever asked. The same holds when a channel member in the Claude organization makes the change on the Configure page, or when an Owner or an Enterprise Claude Tag admin makes it on the channel's page in Organization settings. On those pages the choice is labeled `How Claude participates`.